When staff work in the Claude Desktop app, an organization on a Team or Enterprise plan can define which extensions it approves. The switch is best made during a quiet period, because extensions that staff installed earlier get removed and must be installed again. The order is to enable the control first and add the approved extensions afterward. That control is the desktop extension allowlist, which an Owner finds at Organization settings > Connectors > Desktop.